While building an inventory for her university's IT office, Hana wants to record an identifier beside every place a Slack channel's Claude model or reply setting could come from. For two of those places she can find no identifier to record.

That matches the schema of `anthropic_beta_claude_tag_slack_channel`, the data source in the public-beta Anthropic Terraform provider that reads a Slack channel set up for Claude Tag. Under `sources.model` and `sources.reply_mode`, which name the settings level a value comes from, the `default` and `slack_default` levels list no attributes of their own. The other four levels each carry an identifier. `slack_channel` and `slack_parent_channel` hold `slack_channel_id`, `slack_workspace` holds `slack_workspace_id`, and `slack_grid_channel` holds a nested `slack` attribute with `channel_id` and `workspace_id`. Hana can fill her identifier column from those four and leave it blank for `default` and `slack_default`.